**Q: Does the clinical-trial-protocol skill treat "principle of operation" and "mechanism of action" as two different things for a device? I think it does, but I want to check.**

It does. In Section 6.1 of the clinical-trial-protocol skill from Anthropic's anthropics/healthcare repository, principle of operation means how the device works at a technical level, and mechanism of action means how it achieves its clinical effect. Both belong to the detailed device description.

That description also covers physical characteristics (size, weight, dimensions, shape), all materials in contact with tissue or blood, and each major component with its function. Two items are included only if applicable: the power source (battery type, recharging, expected life) and the software or firmware (version and key functions).